**What happens when a file is too large to read whole in Claude Code**

A file can hold more tokens than Claude Code allows for one whole-file read. Such a request used to fail with a hard error. Starting with Claude Code 2.1.145, the first page of the file comes back in truncated form, and the Read tool marks the result with the notice "PARTIAL view".